**Q: I've avoided streaming because I'd have to rewrite my whole Python tool loop around events. Is there a way around that?**

No rewrite is needed. After you switch the Messages API request from `client.messages.create(...)` to `client.messages.stream(...)`, you can use the events to update your UI while Claude writes. When the stream ends, call `stream.get_final_message()`. It returns the finished response, which is the same kind of object that `client.messages.create(...)` returns. The code that comes after the request in your tool loop, such as the part that runs the tool Claude picked, stays as it was.